# How to run Claude Code's Remote Control server from a script or service

The command `claude remote-control` starts Claude Code's Remote Control server, which in turn starts sessions. Prepare these four things before you run it unattended.

**1. Answer the first-run question by hand.** The command asks "Enable Remote Control?" the first time. In a script or a service, standard input ends before anyone can reply, and you see:

```text
Remote Control did not start: "Enable Remote Control?" got no answer. Run `claude remote-control` at a terminal and answer y once; it won't ask again.
```

Open a terminal as the user that the script or service runs as, run `claude remote-control`, and answer `y`.

**2. Settle the spawn mode.** A second question, `Choose [1/2] (default: 1):`, asks for a spawn mode. Left unanswered, it produces `Remote Control did not start: "Choose [1/2] (default: 1):" got no answer.` You can run the command again and choose, or skip the question with `--spawn=same-dir` or `--spawn=worktree`.

**3. Check the settings file.** When the file given to `--settings` has a problem, the server does not start, because sessions would skip part or all of that file. The error ends with the reason, such as `Invalid or malformed JSON`. Correct whatever it names and run the command again.

**4. Turn on sandboxing through settings.** If the server's sessions should be sandboxed, set `sandbox.enabled` to `true` in a Claude Code settings file. There is no `--sandbox` flag on `claude remote-control`.

A command that supplies both a spawn mode and a settings file looks like this:

```bash
claude remote-control --spawn=worktree --settings ./rc-settings.json
```